A solo founder is building a coaching app that acts on behalf of each user's Zoom account. A test user has approved access and the callback has delivered a code. He now needs to turn that code into a token, and he wants to try it by hand first.

The OAuth 5-Minute Preflight Runbook in the partner-built Zoom plugin for Claude shows the user auth-code exchange. It is a form-urlencoded POST to `https://zoom.us/oauth/token`, with Basic auth built from the base64-encoded client ID and secret. The body sends `grant_type=authorization_code`, the code and the redirect URI.

```bash
curl -X POST "https://zoom.us/oauth/token" \
  -H "Authorization: Basic $(printf '%s:%s' "$ZOOM_CLIENT_ID" "$ZOOM_CLIENT_SECRET" | base64)" \
  -H "Content-Type: application/x-www-form-urlencoded" \
  -d "grant_type=authorization_code&code=$ZOOM_AUTH_CODE&redirect_uri=$ZOOM_REDIRECT_URI"
```

The runbook also requires the `redirect_uri` here to match the Marketplace configuration exactly.